"Restrict verified-domain connectors to your enterprise" changes what an employee with two Claude accounts can do. Suppose one account uses a personal email and the other uses a work email on a domain the Claude Enterprise organization has verified. With the setting off, the employee can sign in to the personal account and connect their work Gmail, which moves company information outside the organization's controls. With it on, that connection is blocked from the personal account, while the work Claude account can still connect the same Gmail.